**Q: Once I've added the Zoom Contact Center campaign script to my page, when should my code start calling the SDK?**

Hold those calls until `zoomCampaignSdk:ready`. The `contact-center/web` skill in the partner-built Zoom plugin, in Anthropic's knowledge-work-plugins repository, makes this the first of its hard guardrails: "For campaign SDK, gate calls behind `zoomCampaignSdk:ready`." The rule applies to the campaign SDK specifically. The skill places that SDK under its external website embed mode, where the Campaign SDK and web scripts form what it calls the `zoomCampaignSdk` pattern.